**Sessions that last longer than their credentials**

Long sessions in a Claude Code self-hosted environment (public beta, Team and Enterprise plans) can keep running past the life of the credential used for Amazon Bedrock or Google Cloud's Agent Platform. A self-renewing method, for example a file-based web identity, avoids the problem, whereas values exported at session start stay unchanged as long as Claude Code is running. Exported AWS credentials carry a second effect: even when meant for a different task, they can end up signing model requests, since Claude Code picks AWS credentials up from its environment. Both cautions concern the runner's wrapper script, set with `--exec-path`.